The systems analyst at a property management company automated the approval of integration requests. Most go through, but one keeps failing, and the colleague who asked for it wants to know what is holding it up.

The response is HTTP status 400 with the code `connector_requires_setup`, an error of the beta Connectors API on the Claude Platform. It says that enabling the connector needs input that only claude.ai's settings can take. For that reason the connector cannot be enabled through the API.

The way forward runs through an owner. An owner who enables the connector in claude.ai approves the Connector Request by doing so. The analyst can route these failures to an owner, and can include the error's details object, `BetaConnectorRequiresSetupErrorDetails`, whose `setup` field names the input that the connector needs.